**The catch-up procedure, step by step**

The catch-up procedure for organization webhooks (Claude API, beta) finds problems whose events never reached you. It has two parts:

1. Confirm that your endpoint's `state` is `enabled`.
2. Check the resources behind each event group you use: user profiles, encryption keys, or customer-owned storage.

Run it at a regular interval, such as once a day. Also run it when you first add event types to an endpoint, once an outage of your endpoint ends, and after you turn an endpoint back on.